"Is it better than having nothing?" a manager at a translation agency asks about the glossary-handling instructions being written for Claude. The developer can't say, since nobody measured how Claude did before.

Evaluation-driven development of an Agent Skill on Claude Platform supplies that comparison. After identifying Claude's gaps and building evaluations that test them, she measures Claude's performance without the Skill. That result is the baseline. She then writes minimal instructions in `SKILL.md`, just enough content to address the gaps and pass the evaluations. From there, every iteration has three moves: run the evaluations, compare the results against the baseline, and refine the instructions. This keeps her working on actual problems instead of requirements that might never materialize. The evaluation system is hers to create, because no built-in way to run these evaluations currently exists.